**Anthropic Human Review under EFS**

Anthropic Human Review is always off in a Claude Platform workspace that uses Enterprise Frontier Safeguards (EFS), which is in beta. You don't switch it off separately: the Claude Console does so for the workspace when you save the EFS selection. As a result, your organization is responsible for reviewing any Safety Cases, the cases that Anthropic sends you for review. Decide who on your team does that work.